Audit events and operational logs are the two streams that a Claude apps gateway writes to stderr. An audit event is a single line of JSON, one per security-relevant event, and these are collected by piping stderr to a log aggregator. Operational logs are human-readable lines that begin with the `[gateway]` prefix and cover boot, warnings, and errors from upstreams.